**Can I borrow our production Claude API key for an afternoon of browser debugging on my own machine?**

Create a separate key for that job. For developing or debugging Claude API calls in a browser on your own computer, use a Developer API key that is scoped to one workspace, pick a workspace that holds no production data, and set a short expiration when you create the key. The caution exists because a credential in webpage code can be copied by anyone who can open the page and then used for anything it allows. With the Anthropic TypeScript SDK you also need to set the `dangerouslyAllowBrowser` client option to `true`. Beyond this local work, call the Claude API from your own back end.